**Q: I'm new to this. I've created a session with the Claude API beta, so how do I send events into it and then see its events?**

All three operations live under the session's `/events` path. Replace `{session_id}` with the ID of your session:

```http
POST /v1/sessions/{session_id}/events          # Send Events
GET  /v1/sessions/{session_id}/events          # List Events
GET  /v1/sessions/{session_id}/events/stream   # Stream Events
```

Sending and listing share one URL and differ only in method: `POST` sends events to the session, while `GET` lists them. To receive the session's events as a stream instead of a list, keep the `GET` method and add `/stream` to the end of the events path.